**Approving a personal access token for a SAML organization before Claude Code setup**

A personal access token has to be authorized for a GitHub organization that enforces SAML single sign-on, or GitHub refuses the repository access check that Claude Code makes before `/install-github-app` setup. Users who supply such a token through `GH_TOKEN` grant the authorization at github.com/settings/tokens: find the token, choose **Configure SSO**, and approve the organization. Rerunning `/install-github-app` is the last step. This is the remedy for the wizard's `Single sign-on authorization needed` warning when authentication comes from `GH_TOKEN`.